Omar, a research engineer, already has a container for saved notes on the Claude API. Now he wants to add a single entry, see all the entries, read one of them and correct a mistake in it.

In the Claude API beta, each entry is a memory, and memories are nested under a memory store. Every path therefore includes `{memory_store_id}`, the ID of the store:

```
POST /v1/memory_stores/{memory_store_id}/memories               Create a Memory
GET  /v1/memory_stores/{memory_store_id}/memories               List Memories
GET  /v1/memory_stores/{memory_store_id}/memories/{memory_id}   Retrieve a Memory
POST /v1/memory_stores/{memory_store_id}/memories/{memory_id}   Update a Memory
```

On the path ending in `/memories`, `POST` creates a memory and `GET` lists the memories. Adding `{memory_id}`, the ID of one memory, narrows the request to that entry, where `GET` retrieves it and `POST` updates it. For his correction, Omar includes the memory's ID, since the shorter path is the one for creation.